**I saw both `session.status_idle` and `session.status_idled` in our codebase and filed it as a typo. Which spelling is correct for Claude Managed Agents?**

Both are, so close the ticket. Claude Managed Agents (beta) has two separate sets of event types. On the session event stream, type strings follow a `{domain}.{action}` convention, giving names such as `agent.message` and `session.status_idle`. Webhook event types form their own set, and some of their names differ from the stream's. The idle event is one of those cases: webhooks call it `session.status_idled`. Code that reads the stream should compare against `session.status_idle`, and a webhook handler must match `session.status_idled`. Changing either one to the other spelling would leave that handler waiting for a name it doesn't receive.